A router inside an interior-design moodboard app picks a Claude model for each job. The organization has Zero Data Retention (ZDR) enabled on Claude Platform on AWS, and some job types are marked to run under it. A developer about to add Claude Opus 5.6 to the router's list can't tell whether the marked jobs may use it.

Claude Opus 5.6 is a Covered Model, a category that requires 30-day data retention unless the organization qualifies to use such models under ZDR. The person to ask about qualifying is the organization's Anthropic account representative.

If the answer is yes, the organization can use Claude Opus 5.6 under ZDR. If it is no, two paths remain. The router can keep the jobs that need ZDR on a model without the 30-day retention requirement, or the team can review the other ways to use a Covered Model.